**Does anthropic 1.x force Pydantic 2? Last time a library hit 1.0 on us it did, and half our models are still v1.**

It doesn't. The `anthropic` Python SDK 1.x still supports both Pydantic v1 and Pydantic v2, so your models need no migration for this upgrade. On the environment side, the changes are these:

- Python 3.10 or later is required.
- The `anthropic` requirement is rewritten, for example to `anthropic>=1,<2`.
- `httpx-aiohttp` is removed if it was pinned only for `DefaultAioHttpClient()`.
- `httpx2`, the `httpx` fork that 1.x uses for HTTP, is declared if your code imports it directly.
- `httpx` stays declared only if something other than the SDK uses it.
- The lockfile is regenerated with the project's own tool.

Nothing else about the environment changes, although call sites in your code may still need edits.